**We've been building on Claude for a while and our request volume keeps growing. Which part of Claude Academy deals with estimating cost, caching, and bulk jobs?**

The "Count, cache, and batch" module does. It is the third module of the Claude Academy course "Give Claude the right context", and it contains four lessons:

- "Check a request's size and cost before you send it"
- "Use prompt caching for system prompts and documents"
- "Cache a conversation that has many turns"
- "Send Claude hundreds of requests in one batch"

For estimating, take the first lesson. Caching is split across two lessons, one for system prompts and documents and one for multi-turn conversations, so pick according to your workload. The last lesson covers bulk jobs, where many requests go to Claude together as a batch.